Dmitri is designing a database table for a game studio's internal dashboard. Each row should record one of the Anthropic-assigned routes that the studio sets up for its MCP (Model Context Protocol) servers, and he needs to know which columns the creation response can fill.

In the Claude API's Tunnels API, Create Tunnel (`POST /v1/tunnels`) returns a `BetaTunnel` object, which represents an MCP tunnel. It has six fields:

- `type`, always `"tunnel"`
- `id`, the unique identifier
- `archived_at`, a datetime string or null
- `created_at`, a datetime string
- `display_name`, a string or null
- `domain`, the Anthropic-assigned hostname

Dmitri makes the `archived_at` and `display_name` columns nullable and uses `id` as the key. He should expect to revisit the table, since the Tunnels API is in research preview and may change without a deprecation period. His requests need the `anthropic-beta: mcp-tunnels-2026-06-22` header.